**Three checks when Claude Code does not accept an API key**

A person who has exported an API key and still cannot use Claude Code can ask three questions. Is the key present in this particular shell? Running `echo $ANTHROPIC_API_KEY` answers that. Has the key been approved when Claude Code asked whether to trust it? Does the organization require SSO login, while the key is a Console key? These are the common reasons Claude Code reports "Not authenticated" despite `ANTHROPIC_API_KEY` having been set.